Moderators of a gaming chat community want the final say before their Go bot bans anyone. The bot's author saw a TypeScript colleague refuse a Claude tool call from outside the tool and tried to copy the trick by appending messages. The ban still went through.

The colleague's technique is a take-over, where application code answers the tool calls itself so that the runner skips them. The tool runner (beta) in the Claude API Go SDK has no such mechanism. `AppendMessages` neither takes over the loop nor stops the tool function.

In Go, the check goes in the tool's handler. The handler asks for the moderator's decision before it does anything and returns a "user declined" result when the answer is no, so the user is never banned. Writing a manual agentic loop is the other path, and it is the recommended one for human-in-the-loop approval.